**Left out `initial_events` on purpose because I want to send work later. What state is my Claude Managed Agents session in meanwhile?**

It is registered and nothing more. `initial_events` is what seeds a session at creation time; without it, the create call records the session but neither begins work nor provisions the sandbox, the container where the agent's tools execute. That sandbox comes up later, at the moment the session first needs it. One thing has already happened, though: attached resources were resolved during creation, so a bad `file_id` or an unreachable GitHub repository would have surfaced on the create call. Don't write code that expects a running container just because the session object came back.